**Code review checklist for a switch to regional Claude routing**

*A teammate's pull request claims to move our Bedrock traffic to a regional endpoint. What exactly should I verify before approving?*

Check two things, because regional routing (CRIS) for Claude on the `bedrock-runtime` endpoint needs both.

First, look at the model ID. The `global.` prefix has to be gone, replaced by a regional prefix, so `global.anthropic.claude-opus-4-6-v1` becomes, for example, `us.anthropic.claude-opus-4-6-v1`. The new prefix must be one that this particular model takes, since the endpoint types on offer are listed per model.

Second, look at where the request goes. The AWS region in the client or URL must be covered by that prefix, as `us-west-2` is for `us.`.

Also flag the cost: on Claude 4.5 and later models outside AWS GovCloud, regional endpoints carry a 10 percent premium over global ones.